**Checklist for `no signatures found`**

`no signatures found` from cosign, during verification of a Claude Enterprise MCP tunnel release, calls for three checks:

- cosign is version 3 or later.
- The address is the public one on `us-docker.pkg.dev`.
- The digest equals the one in the MCP tunnel releases list.

Run the verification again once all three hold. An unchanged message means the chart or image must not be installed or run, and your Anthropic account team should be contacted.